Successful requests don't prove that storage is healthy. A workspace enrolled in the Enterprise Frontier Safeguards (EFS) beta continues to serve traffic for a while even though Anthropic has lost the ability to write to its customer-owned Amazon S3 bucket for Sealed Safety Data. Refusals can follow once that stretch runs out, at most 24 hours in. This window of continued service is called the grace period.